**A listed remote session whose transcript request returns 404**

A script can list remote sessions with the Compliance API's `GET /v1/compliance/apps/sessions/remote`, request one session's transcript from the messages endpoint, and receive a 404 for a session it just saw. One cause is a session caught in a short-lived state that ends before it has any transcript content. The list shows such sessions, but the messages endpoint does not serve them. They can be recognized in the list by a `status` of `pending`.